**Q: I've been building a mod for Claude Code and want two things: a real notification when something finishes, and list rows people can press that show a bit of extra detail. Is either possible?**

Both became possible in Claude Code 2.1.295. For notifications, mods got `$.ui.notify`. It raises a native notification by way of the user's own notification setting, and it reports which channel sent it. For the rows, a mod's `Button` can now hold children, namely strings and `Text`. That lets one row of a list be a single pressable element with a chip or a dim detail inside it, which is the layout you describe.